**Q: I've used srt on a Mac with local binding turned on. My understanding is that opening loopback on Windows gives the same exposure, while Linux does something different. Is that correct?**

Yes. In Anthropic Sandbox Runtime (srt), open loopback on Windows (alpha) behaves the same as macOS with `network.allowLocalBinding` on: services listening on the machine's loopback addresses become reachable by sandboxed commands, whoever started them, including a local proxy or forwarder that the domain allowlist does not cover. The setting has the same name on both systems. Linux takes another approach and gives the sandbox its own loopback instead of exposing the machine's.